**Onboarding memo: ground rules for cost work on our Claude apps**

To engineers joining the cost-reduction effort: these rules govern the order in which we change things.

**Rule 1. Respect the sequence.** On apps that have an eval (a test that scores output quality), we work through the cost levers in a fixed order, and prompt-cache health is Step 0. Skipping ahead is not a shortcut, because a step done late spoils or wastes the steps that ran before it was fixed.

**Rule 2. Treat cache health as ongoing work.** Three habits apply:

- Verify the cache again whenever something changes, since a check at setup is not enough.
- Learn how the usage fields of a Claude API response look when caching is working.
- If cache reads decline, track down the exact invalidator.

**Rule 3. Apps without an eval use a different order.** Caching still comes first there. After it come input trimming, agent-loop hygiene, output, batch and effort, with the model as the final lever.

**Rule 4. Know why the model moves between the two orders.** New colleagues often ask why we try other models early on one app and postpone it on another. With an eval we can see when a stronger Claude model at lower effort turns out to be the cheaper configuration, so we explore model and effort together near the start. Without an eval we have no way to confirm that quality held, which makes a model swap the most dangerous change on the list. It waits until the other six levers have been worked.